Some organizations limit which plugin marketplaces developers may add to Claude Code yet want everything on their own GitHub Enterprise Server (GHES) host permitted. Enumerating each repository is unnecessary, because the allowlist can match the hostname. The admin, on a Team or Enterprise plan where GHES is supported, adds this to the `managed-settings.json` file or the equivalent MDM policy, using the `hostPattern` source type inside `strictKnownMarketplaces`:

```json
{
  "strictKnownMarketplaces": [
    {
      "source": "hostPattern",
      "hostPattern": "^github\\.example\\.com$"
    }
  ]
}
```